A developer is writing a raw HTTP client for a travel-booking assistant. She wants the assistant to keep answering travelers while a slow fare search runs, and she is listing the headers that her requests must carry.

The feature she needs is async tools in Claude Managed Agents, in beta on select models such as Claude Sonnet 5.6. It requires one beta header, `managed-agents-2026-04-01`. No other beta header is listed as required for async tools.

The header and the switch are separate things. Async tools are turned on for a single session, through a field set when that session is created:

```json
{"async_tools": {"type": "enabled"}}
```

Her client therefore needs both: the `managed-agents-2026-04-01` beta header and the `async_tools` setting. It also has to answer each tool call that needs a confirmation or result from her application when that call's event arrives.